**Caching that must work where the platform will not place the breakpoint**

Not every combination of Claude model and platform can pick a cache breakpoint on the developer's behalf. On those that cannot, sending `cache_control` at the request's top level gets the call rejected. The code should omit that field and tag blocks directly, for example the last system text block:

```json
"system": [
  {"type": "text", "text": "<large shared prompt>", "cache_control": {"type": "ephemeral"}}
]
```

The feature whose availability needs checking per model and platform is automatic caching.